The class `Anthropic\Core\Exceptions\APIException` sits above the exceptions that the Anthropic PHP SDK raises in two situations: it cannot connect to the Claude API, or the API returns a 4xx or 5xx error response. What is thrown is a subclass, so catching the parent handles both:

```php
try {
    $message = $client->messages->create(
        maxTokens: 1024,
        messages: [['role' => 'user', 'content' => 'Hello, Claude']],
        model: Model::CLAUDE_OPUS_5_6,
    );
} catch (\Anthropic\Core\Exceptions\APIException $e) {
    // connection failure, or a 4xx or 5xx response
}
```